A plant's IT lead is tracing how a customer's request for a price becomes a quote, and wants to know what passes between the step that studies the part and the step that works out labor time. In the claude-for-manufacturing plugin, in the anthropics/claude-plugins-official repository on GitHub, that handoff is the geometry estimate. It is one of the plugin's handoff contracts, files that define the shape one skill emits and another consumes, and it is at contract version 1.

It has two possible authors. The `rfq-to-quote` skill emits it at its design step, step 7, or an estimator types it by hand. The `quote-build` skill consumes it at the hours step. It belongs to Chain 1, RFQ to quote, steps 7 to 9. The plugin keeps such contracts separate from either skill because a contract owned by its producer drifts toward whatever the producer found convenient.